`client.Beta.Sessions.New` starts a Claude Managed Agents session from Go by joining two things created earlier: an agent, passed as `Agent`, and an environment, passed as `EnvironmentID`. Anthropic's minimal example additionally fills in a `Title` and turns on `AsyncTools`.

```go
session, err := client.Beta.Sessions.New(ctx, anthropic.BetaSessionNewParams{
    Agent: anthropic.BetaSessionNewParamsAgentUnion{
        OfBetaManagedAgentsAgent: &anthropic.BetaManagedAgentsAgentParams{
            ID:      agent.ID,
            Version: anthropic.Int(agent.Version),
        },
    },
    EnvironmentID: environment.ID,
    Title:         anthropic.String("Quickstart session"),
    AsyncTools: anthropic.BetaManagedAgentsSessionAsyncToolsParamsUnion{
        OfEnabled: &anthropic.BetaManagedAgentsSessionAsyncToolsEnabledParams{},
    },
})
```

Go SDK 2.16.0 and earlier spell the variant `OfBetaManagedAgentsAgents`.